Half of the inventory, 10/20 rows, could be exercised by a single file during the run1-toml dogfood of Anthropic's code-migration kit, and that half included both UNKNOWN-class decisions. The file in question was encoder.py from the Python library toml 0.10.2. This breadth of coverage is listed in selection.md as one of the reasons it was selected for the stress test.